**I'm new to custom roles. If I build one for engineers who only need Claude Code and turn chat off, will they be locked out completely?**

They won't be. On Claude Enterprise, members whose custom role doesn't grant chat don't see Claude's chat interface, and they land on their settings page when they sign in. Other products the role grants, such as Claude Code or Cowork, stay accessible from that settings page and from the relevant apps. Chat is enabled by default in every custom role, so this only happens when you deliberately toggle it off. Permissions are additive, so an engineer who holds another role that grants chat will still have it.